**We've been putting every internal MCP server behind one Claude Enterprise MCP tunnel, and I assumed it could take as many as we like. Now the tunnel client logs `exceeds limit 100`. What are our options?**

A tunnel has a route limit, and that message in the tunnel client's log means your tunnel has gone over it. There are three ways forward:

* Remove routes.
* Move some of the routes to another tunnel.
* Ask your Anthropic account team about the route limit.

If you choose to create another tunnel for the moved routes, keep in mind that the number of tunnels is limited too: claude.ai reports when the limit of 10 tunnels is reached.